A genealogy site's developer started writing regular expressions to pull model names out of Claude billing line labels, hoping also to isolate what Claude's script runs cost when it cleans census tables. The legacy Usage and Cost API already does that parsing.

Grouping `/v1/organizations/cost_report` by `description` returns detailed breakdowns that include parsed fields such as `model` and `inference_geo` (the data residency dimension):

```bash
curl "https://api.anthropic.com/v1/organizations/cost_report?\
starting_at=2025-01-01T00:00:00Z&\
ending_at=2025-01-31T00:00:00Z&\
group_by[]=description" \
  -H "anthropic-version: 2026-10-21" \
  -H "x-api-key: $ANTHROPIC_ADMIN_KEY"
```

Costs of code execution are grouped under `Code Execution Usage` in the description field. Looking for them in `/v1/organizations/usage_report/messages` finds nothing, because code execution is not included in the usage endpoint. The request takes Admin API credentials for a Claude Console organization; for new work, the Usage and Cost Analytics API (beta) is recommended.